To save effort, a freelance developer building a contract-summary tool estimated usage in his test script by dividing character counts by a fixed number. His numbers say model A is cheaper than model B, and he wants to know whether he can rely on that before committing.

He cannot, according to the audit checklist in Anthropic's eval-audit-and-sweep skill, part of the "Picking the Right Model" workshop materials. It warns that estimating token counts from string length is routinely off by enough to reverse a cost comparison. The fix is to read the counts from the usage block that the API returns with each response and store them for every trial. The fields to keep are input tokens and output tokens, plus cache-read and cache-write tokens wherever the API exposes them.